Which model can an agent use if its application relies on event notifications instead of polling? For webhooks in Claude Managed Agents, a beta feature, the two Haiku options are `claude-haiku-4-5-20251001` and `claude-haiku-5-5`. Sonnet offers four: `claude-sonnet-4-6`, `claude-sonnet-5`, `claude-sonnet-5-5` and `claude-sonnet-5-6`. The seven Opus IDs are `claude-opus-4-5-20251101`, `claude-opus-4-6`, `claude-opus-4-7`, `claude-opus-4-8`, `claude-opus-5`, `claude-opus-5-5` and `claude-opus-5-6`. Mythos contributes `claude-mythos-preview`, `claude-mythos-5`, `claude-mythos-5-1` and `claude-mythos-5-2`, and Fable completes the list with `claude-fable-5`, `claude-fable-5-1` and `claude-fable-5-2`.